The `anthropic-workspace-id` header matters to Anthropic Python SDK users under one condition: the API key is a personal key or a service account key, and it is scoped to the organization. With such a key, requests to the Claude API must include this header, and its value is the workspace ID. API keys are not the only way to authenticate; Workload Identity Federation is another available option.